`strictPluginOnlyCustomization`, set in Claude Code managed settings to a value such as `["skills", "agents"]`, changes how a team distributes its customizations. Skills and subagents checked into a repository no longer load, so the team packages them in a plugin in the approved marketplace instead. Custom slash commands are affected too: Claude Code stops loading them from the `.claude/commands/` or `.claude/skills/` folder, whether that folder belongs to a repo or to an individual engineer.